**Keeping memory use low on a 100,000-request batch**

A Claude Message Batch may hold up to 100,000 requests or 256 MB, whichever is reached first, and its results can be large too. Stream them instead of downloading everything at once. Each streamed result can be handled by its type, whether `succeeded`, `errored` or `expired`. In the Anthropic Python SDK, the method that streams in chunks is `client.messages.batches.results`:

```python
import anthropic

client = anthropic.Anthropic()
batch_id = "msgbatch_01HkcTjaV5uDC8jWR4ZsDV8d"

done, failed, timed_out = [], [], []
for result in client.messages.batches.results(batch_id):
    match result.result.type:
        case "succeeded":
            done.append(result.custom_id)
        case "errored":
            failed.append(result.custom_id)
        case "expired":
            timed_out.append(result.custom_id)
```